Prompt caching changes what `input_tokens` reports in a Claude API response's `usage`: only tokens after the last cache breakpoint are counted. A trigger for on-demand compaction (the summarization beta, header `compact-2026-09-04`) therefore has to add `cache_read_input_tokens` and `cache_creation_input_tokens` to its size estimate. The token counting endpoint offers an alternative, since the same messages can be sent to it. In Python, with `response` as the latest reply:

```python
usage = response.usage
conversation_tokens = (
    usage.input_tokens
    + usage.cache_read_input_tokens
    + usage.cache_creation_input_tokens
    + usage.output_tokens
)
```